The Claude Compliance API integrations are aimed at IT and security teams. Anthropic summarizes their purpose in one line: "New Compliance API integrations let IT and security teams govern Claude like the rest of their stack." In the Claude changelog, the entry announcing these 28 integrations is filed under the product Claude and is marked with two account types, Enterprise and API.